The phrase "Vertex AI" is not how Anthropic's docs title Claude's presence on that Google Cloud service. A developer whose application reaches Claude through Vertex AI should look for the wording that ends in "Google managed". In full, the documented name is "Claude Models on Google Cloud (Google managed)". Anything titled "(Anthropic managed)" describes another offering and should not be read as guidance for Vertex AI.